An HTTP 502 reported by Claude in Claude Tag, with a reason beginning `injection failed ("<connection name>")`, is the symptom that appears when Google refuses a token request from a service-account connector over a missing scope. To check for this cause, an admin compares the connector's **Scopes** field (or `https://www.googleapis.com/auth/cloud-platform`, when the field is empty) against the Google Admin console. Any requested scope that is absent must be added to the service account's domain-wide delegation entry.